**Q: All our Claude requests look the same, whichever end customer triggered them. What's the quickest way to get attribution into our code?**

Have Claude make the change with the `user-profiles` subcommand of the `claude-api` skill:

```text
/claude-api user-profiles
```

This subcommand helps you modify your Messages API code to do two things: create user profiles for the end customers who use Claude through your product, and attribute requests to them.

Check your version first. The subcommand belongs to the `claude-api` skill as bundled with the latest version of Claude Code, so update Claude Code if you're running an older release.